# Questions from administrators who pin models in Claude Code

These answers assume a deployment on a third-party provider where aliases such as `opus` and `sonnet` are tied to fixed versions through `ANTHROPIC_DEFAULT_*_MODEL` variables.

**What goes in the `options` field of the `modelPicker` managed setting?**
`modelPicker` controls the rows of the `/model` picker when its `replaceBuiltInOptions` field is `true`. Each entry in `options` looks like `{ "model": "opus" }`. A pinned model is written as its alias, and every other model is written as the provider's model ID.

**Does replacing the built-in rows affect automatic model fallback?**
To keep fallback working, add the provider's IDs for the fallback versions to `options`. If Opus isn't pinned, that means, for example, versions 4.8, 5, and 5.5. If Sonnet isn't pinned, it means versions 5 and 5.5.

**How do I verify that the setting applied?**
Open a new session and run `/model`. The **Default** row appears, along with rows from your list and any other model that session is using.

**We pinned Opus 4.6 without `[1m]`. Can a user still get the 1M context window?**
Yes. Running `/model opus[1m]` makes Claude Code add the suffix to the model named in `ANTHROPIC_DEFAULT_OPUS_MODEL`, with no edit to the variable. The Sonnet equivalent is `/model sonnet[1m]`.

**Why does an `availableModels` allowlist entry fail to match on Google Cloud's Agent Platform?**
Look for an `@` date in the ID that Claude Code requests. The entry has to carry the date as well. For the ID `claude-sonnet-4-5@20250929`, the bare entry `claude-sonnet-4-5` is not a match, whichever `availableModelsMatch` setting is in use. That particular model, Sonnet 4.5, has retired on Agent Platform, and requests to it fail.